The (`artifact_type`, `is_shared`) cube is what the Claude API's beta Get Artifact Activity endpoint, `GET /v1/organizations/analytics/artifacts`, returns for an organization. "Cube" here means activity rows laid out along two dimensions: the artifact's MIME type and whether it is shared. The full cube comes back by default. Adding `group_by[]` breaks it out further per product, per member or per RBAC (role-based access control) group, and adding `filter[]` scopes it to matching activity.

```bash
curl -G https://api.anthropic.com/v1/organizations/analytics/artifacts \
    -H "Authorization: Bearer $ANTHROPIC_API_KEY" \
    -d 'date=2026-09-01' \
    -d 'group_by[]=product' \
    -d 'filter[]=is_shared:true'
```